An empty `strictKnownMarketplaces` allowlist, `[]`, is a Claude Code lockdown that shuts out every marketplace source, the official one included, and its effect outlasts the policy. Under this or any other policy that blocks the official plugin marketplace, Claude Code records the blocked registration attempt and doesn't retry once the policy changes. Such a machine gets the official marketplace back in only three ways: an `extraKnownMarketplaces` entry for it, an `enabledPlugins` entry for one of its plugins, or a manual `/plugin marketplace add`.